# Three teams, three status codes: case studies in Safety Cases API access

Three fictional teams on Claude Platform tried a Console Admin API key against the Safety Cases API, the beta part of the Compliance API for cases that Anthropic sends an organization. All ran this Python SDK check with the key in `ANTHROPIC_ADMIN_KEY`:

```python
import os
import anthropic

client = anthropic.Anthropic(api_key=os.environ["ANTHROPIC_ADMIN_KEY"])

for case in client.beta.compliance.review.cases.list(limit=100):
    print(case.id, case.status.type)
```

**Team A saw no output.** The request returned 200 and the list was empty. That is a pass: the key can list Safety Cases.

**Team B reused an old key and was refused.** A 401, 403, or 404 means that the key can't list cases. They confirmed that the whole key had been sent, and then found that it predated the API's availability to their organization. Such a key never gains access. An organization admin created another Console Admin API key, with no scopes to choose, and the list call returned 200. Had the fresh key met 403 or 404, the conclusion would have been that the API isn't available to the organization. A test organization's keys don't get access at all.

**Team C had a working key that began returning 403.** Their organization had just joined a parent organization, which removes access from keys created before the move. A newly created key restored it. The new key still showed only their own organization's cases, since a parent doesn't extend a key's reach.

Teams B and C finished by deleting the Console Admin API keys that they no longer needed.